Future quotes get sharper when past results are written down. A won proposal serves as a comparable for later jobs, and a lost one is worth even more, yet no other part of Anthropic's Small Business plugin captures lost proposals. Sending a proposal and moving on forfeits that information. So Claude is told to log whether the result was won, lost or no response, plus the final price and, where known, the reason. The instruction and these arguments come from the gotchas file of the plugin's proposal-builder skill.